# Design Note: Registering the Resource URL or Omitting It for a Claude Desktop MCP Server on Microsoft Entra ID

**Context.** A managed MCP server in Claude Desktop fails sign-in with Microsoft Entra error `AADSTS9010010`, meaning that Entra ID rejects the OAuth `resource` parameter. Two fixes are available.

**Option A: register the URL.** The URL that Claude Desktop sends is added to the API's Application ID URIs. That URL comes from the `resource` field in the server's protected-resource metadata. If the field is only an origin, Claude Desktop appends a trailing slash, and because Entra ID doesn't accept a URI ending in a slash, this option is then unavailable. It has three further costs:

- Someone needs permission to edit the API's app registration.
- For a domain that the tenant hasn't verified, such as a vendor's hostname, every app using the API moves to v2.0 tokens unless a documented alternative is used.
- A token is still refused when a requested API scope belongs to a different app registration.

**Option B: omit the parameter.** Setting **Omit resource parameter** to **On** leaves Entra ID untouched. The **Scope** field then decides which API the token is for, and Claude Desktop doesn't check that the scope is this server's. The scope must therefore be written in full: the Application ID URI listed under **Expose an API** on the app registration for the server's API, then a slash, then the scope name.

```text
api://<api-app-id>/<scope-name> offline_access
```

Entra ID interprets an unprefixed scope as a Microsoft Graph scope, so the MCP server could end up holding a Microsoft Graph token.